**I'm new to plugins. Since Abacum shows up in the Claude marketplace, does Anthropic guarantee that its tools work properly?**

No, and the Abacum plugin's marketplace page says so directly. Its warning reads: "Only use plugins from developers you trust. Anthropic does not control which tools developers make available and cannot verify that they will work as intended or that they won’t change."

The developer therefore decides which tools the plugin offers, and the 24 tools listed on the page, such as `abacum_execute_sql` and `abacum_apply_input_table_edits`, could change. Before connecting Claude to your actuals, budgets, forecasts and scenarios in Abacum, decide whether you trust the plugin's developer.